**How does Anthropic's sector-overview skill handle the forces pushing an industry forward or holding it back?**

It covers them under "Key Trends & Drivers", the last part of the market overview step. The sector-overview skill, found in the market-researcher plugin of anthropics/financial-services, asks for secular tailwinds, kept to 3-5 major trends, and for the headwinds and risks that work against the sector. Three further topics follow: technology disruption vectors, regulatory developments, and merger and acquisition (M&A) activity along with consolidation trends. The 3-5 count applies only to the tailwinds, and the skill gives no number for the other four topics.